**What to say to get a diligence update**

A legal operations manager has set up the corporate-legal plugin from Anthropic's anthropics/claude-for-legal repository. He wants to tell the company's lawyers which everyday requests should bring up a status report on a deal's document review.

The relevant skill is deal-team-summary, which turns diligence findings into a briefing for a chosen audience. Its description lists the requests it is meant for:

- "brief the deal team"
- "what's the state of diligence"
- "summarize findings for [audience]"
- "deal update"

The skill is also meant to be used on the briefing cadence, the regular schedule of updates for the deal team. That cadence is recorded in the deal team briefing section of `~/.claude/plugins/config/claude-for-legal/corporate-legal/CLAUDE.md`. A lawyer can therefore ask in plain words at any point, or produce the brief when the scheduled update comes due.